**Directory first, then Zapier**

Connecting a new tool in Anthropic's small-business plugin follows a fixed order, according to the business-pulse skill's instructions: the connector directory is checked first, and Zapier is the route otherwise. Hand-building an integration against a raw API is ruled out. Business-pulse, the plugin's one-page business snapshot, has Claude offer this path when an owner wants a tool it doesn't list or that isn't connected. The skill that carries it out is `build-connector`.